**If all I do is retarget our Claude API calls from Claude Opus 4.6 to Claude Opus 5.6, which defaults shift under me?**

Watch thinking and effort. Adaptive thinking, where the model decides how much to think, is always on in Claude Opus 5.6. Claude Opus 4.6 supports adaptive thinking too, alongside a deprecated manual extended thinking mode that uses `budget_tokens`. The effort parameter, which steers adaptive thinking, defaults to `high` on Claude Opus 4.6 and to `medium` on Claude Opus 5.6 on the Claude API, so requests that never set effort will run at a different level after the move. The size limits carry over: both models have a 1M-token context window and 128K max output on the synchronous Messages API.